**I promoted user interjections to system messages so they'd carry more weight. It backfired.**

*Agent on Claude Haiku 5.5. Messages typed while tools run get inserted as `role: "system"` after the results, and sometimes nothing happens.*

Claude Haiku 5.5 and Claude Sonnet 5.5 are trained to resist prompt injection arriving through tool results, so a system message directly after a tool result can be taken for untrusted text and ignored. Lay the turn out like this instead:

1. A `user` message with the `tool_result` blocks, and after the last one a `text` block holding what the user typed.
2. If your harness has a notice, such as a reminder, a separate mid-conversation system message after that `user` message.

Never combine a notice and the user's words in one block.